**I'm drafting a copyright complaint to Anthropic about something a Claude user did. What has to be in it?**

A written copyright infringement claim to Anthropic must contain six items:

1. A physical or electronic signature of the person authorized to act for the copyright owner.
2. A description of the copyrighted work you allege was infringed.
3. A description of where the allegedly infringing material is located on the platform.
4. Your contact information.
5. Your statement of a good-faith belief that the use is not authorized by the owner, its agent, or the law.
6. Your statement, under penalty of perjury, that the notice is accurate and that you are the owner or authorized to act for the owner.

All six are required.